To have code formatted or linted automatically, or to block unsafe commands, Claude Code can run a shell command on its own at a set moment: when a session starts, after an edit, or before Claude uses a tool such as bash. You can view how these are configured for tool events by typing `/hooks`. A shell command tied to a lifecycle point in this way is a hook.